A user who says "compare X, Y, Z's ads" may name more than one brand that QuickDesign's Spy Brands ad library hasn't indexed. Prompting separately for each one is the wrong response, and so is registering them all in a single turn unasked. What the QuickDesign skill wants from Claude is a single multi-select `AskUserQuestion` that lists every missing brand together.